Watching a long reply arrive bit by bit, a data analyst asks why lengthy answers take longer and cost more than short ones. Lydia Hallie's July 7, 2026 article on Claude Code traces both to the way a language model generates text. The model does not produce a whole answer at once. It predicts one token (a small piece of text), appends it to the sequence, and runs the whole computation again to get the next one. The sequence grows by exactly one token per step. A 200-token response is therefore 200 separate passes through the weights, the fixed numbers that turn input into probabilities. According to the article, this loop is where most of the user's wait time and output cost come from.